Claude Code Action is a general-purpose Claude Code action for GitHub pull requests and issues, published in the GitHub repository anthropics/claude-code-action. It does two broad kinds of work: it answers questions, and it implements code changes. Its README lists questions about code, architecture and programming among the former, and simple fixes, refactoring and new features among the latter.